**Q: An old tutorial tells me the header for Claude's MCP connector is `mcp-client-2025-04-04`. Should a brand-new project copy that?**

Don't start from it. The `mcp-client-2025-04-04` version of the MCP connector is deprecated, so the tutorial describes a previous version of the feature.

The MCP connector is the Messages API feature that connects Claude to remote Model Context Protocol servers without a separate MCP client. Its status is beta, and the beta header listed for it is `mcp-client-2026-11-21`. You may also run into `mcp-client-2025-11-20`, the value that Anthropic's basic Python example passes in `betas`. The version marked as deprecated is `mcp-client-2025-04-04`.